No instructions for your tool in a step that fixes a Claude Enterprise MCP tunnel's wrong domain or ID? With Kustomize, `kubectl apply` or Argo CD, use the Helm ones. Other defaults hold too until a step overrides them. The working location for Docker Compose is the deployment directory of the install, and the Helm values file is `values.yaml`. A custom install name is substituted throughout, in this procedure and in those it leads to, for the default `mcp-tunnel`, as in commands that begin `kubectl -n mcp-tunnel`.